A solo developer is writing a recipe-sharing site in TypeScript and wants a "dishes like this one" panel driven by meaning instead of hand-assigned tags. Because Anthropic offers no embedding model, he picks Voyage AI by MongoDB to convert recipes into embeddings, the numeric vectors used to compare text semantically. He has just generated a model API key in his MongoDB Atlas project and wants to know whether the key is all that the client needs.

One more setting matters. Voyage AI publishes an official TypeScript client, and using it with a model API key from Atlas requires setting the client's `environment` option to this value:

```text
https://ai.mongodb.com/v1
```

The host in that URL, `ai.mongodb.com`, is the one that Atlas model API keys work with. Keys scoped to a geography are the exception, since they use that geography's endpoint.